# Questions and Answers on Zoom REST API Pitfalls

The answers here come from `build-zoom-rest-api-app`, a skill in the partner-built Zoom plugin published in anthropics/knowledge-work-plugins.

**When does a meeting UUID need special encoding in a path?**
When it begins with `/` or contains `//`. Such a UUID has to be URL-encoded twice. For the UUID `/abc==`, a single pass yields `%2Fabc%3D%3D`, and the second pass yields `%252Fabc%253D%253D`, which is the form to send.

```javascript
const encoded = encodeURIComponent(encodeURIComponent(uuid));
```

**What does a recording download need?**
Two things. A recording's `download_url` requires Bearer token authentication, and the URL may redirect, so redirects must always be followed:

```bash
curl -L -H "Authorization: Bearer ACCESS_TOKEN" "https://zoom.us/rec/download/..."
```

**What difference does the trailing `Z` make in a timestamp?**
It marks UTC. A value in the format `yyyy-MM-ddTHH:mm:ssZ` is UTC time, whereas `yyyy-MM-ddTHH:mm:ss` is local time and relies on the `timezone` field.

**Do all endpoints accept both time formats?**
No. Some report APIs take UTC only, so check the API reference for the endpoint in question.

**What replaces the JWT app type?**
Server-to-Server OAuth. Zoom's Marketplace "JWT" app type for REST API access is deprecated, and the replacement flow gets its token from the account ID, client ID and client secret.

**Does that deprecation reach the Video SDK?**
It does not. Only the Marketplace app type is deprecated; the JWT token signatures that the Zoom Video SDK uses are not affected.